Hana designs event microsites and banned Arial and Inter in her instructions to Claude. The next five sites all arrived in Space Grotesk instead, and they looked like siblings.

The Claude Cookbook's frontend aesthetics prompt (October 2025, demonstrated with `claude-sonnet-5-5`) handles both halves of this problem. Its typography instruction asks for fonts that are beautiful, unique and interesting, and it steers away from generic fonts like Arial and Inter toward distinctive choices. Its closing paragraph then warns Claude about repeating itself:

```text
Vary between light and dark themes, different fonts, different aesthetics. You still tend to converge on common choices (Space Grotesk, for example) across generations. Avoid this: it is critical that you think outside the box!
```

Hana's ban covered only the first half. She appends the full prompt, which is wrapped in `<frontend_aesthetics>` tags, to her system prompt or CLAUDE.md file so that Claude is also asked for variation.